A retail chain has opened a new store, and the operations coordinator has to reflect it in the company's Phished account. There is a new site, a new team, several new employees, and a colleague who needs admin rights. She would like to handle this from Claude.

The Phished connector, listed in the Claude Marketplace, connects Claude to a Phished tenant (an organization's own Phished environment) and includes five tools for adding people and organizational structure. The new store matches `create-location`, and the new team matches `create-department`. Each employee is added with `create-recipient`, while the colleague who will help manage the account is added with `create-administrator`. To set up a target list, the connector provides `create-target-list`. These tools are available because, according to Phished's listing, its MCP server gives access to all endpoints in the Phished API.